**How should I prompt Claude Sonnet 5.6 if I want a schedule for my engineers rather than for the model?**

Ask for a timeline outright and say who will do the work, for example: "Give me a timeline. Two engineers on my team will do this work."

Both parts matter because the API adds a short note to the system prompt telling Claude Sonnet 5.6 its approximate writing speed. The model bases rough time estimates on that speed, and for a task you give it, the estimate usually assumes that the model does the work itself. Its plans might also leave out timelines and waiting periods, such as for a rollout. As another side effect, Claude Sonnet 5.6 might mention its speed or repeat the note in a reply.